**Q: Zoom Probe SDK network test hangs, no final report. Where to start?**

Three checks apply when `startToDiagnose` does not return its final report in the expected duration, according to the Probe SDK troubleshooting guide in the Zoom plugin (in Anthropic's knowledge-work-plugins repository). First, confirm that your `probeDuration` and `connectTimeout` values are reasonable. Second, make sure the domain is reachable, along with the optional JS/WASM URLs. Third, verify that browser or network policies are not blocking the probing paths. The guide files this under the heading "Network diagnostic never completes".